A small software shop had always configured Claude Desktop through Setup. Its administrator then pushed a device profile, the first these computers had ever received, holding only `organizationAnnouncement`. Soon developers complained that WSL sessions would not open and that shell commands in Code on their Macs had lost the network.

The Claude Desktop v5.1231.0 (2026-11-10) notes on `organizationAnnouncement` warned of both effects, and they come with any device profile, not just this key. A computer's first device profile blocks WSL sessions. Where settings were made in Setup, that first profile also cuts off network access for Code's shell commands on macOS and Linux.

For the network, the administrator sets `coworkEgressAllowedHosts` in Setup; access stays cut off until that key is set there. For WSL, the later v5.11492.0 notes said the block lasts until `disableWslSessions` is set to `false` machine-wide.